A new hire inherits an integration and sees permission names starting with two letters and an underscore. She also notices that many API names in the reference she is reading appear twice, and she wants to know why.

Those are Zoom IQ scopes. In the classic OAuth scopes reference of the Zoom plugin for Claude (anthropics/knowledge-work-plugins), the Zoom IQ group uses the `iq_` prefix, with families including `iq_account`, `iq_coaching`, `iq_comment` and `iq_conversation`. A scope is a named OAuth permission, and full names look like `iq_coaching:read` or `iq_comment:write:admin`. The repeated entries come from many associated APIs being listed in both a current version and a version marked [Deprecated]. Under `iq_coaching:read`, for example, she finds Get conversation scorecards alongside Get conversation scorecards [Deprecated], and the bracketed tag tells her which entry is the deprecated one.